**What's different about self-hosted Claude Managed Agents sandboxes on Google Cloud compared with the Claude API?**

The worker, meaning the process on your infrastructure that claims queued sessions and runs tool calls. On Claude Models on Google Cloud (Anthropic managed), self-hosted sandboxes are in beta for all models, as on the Claude API, but you write your own worker instead of running a prebuilt one. It calls the Environments Work endpoints directly and authenticates with Google Cloud credentials; environment keys generated in the Claude Console don't work there.

Grant the worker's Google Cloud identity `roles/claude.user` on the project, which includes every permission a worker needs. Give the worker an ID that no other worker uses, and send it in the `Anthropic-Worker-ID` header each time the worker polls for work.